The founder of a small podcast-transcription service is estimating costs for an agent that cleans up transcripts with shell commands. Her spreadsheet counts only the model requests in which the agent does its own work, and she asks her developer whether anything else could reach the model.

Something else can, in Claude Managed Agents on Amazon Bedrock (beta). Under the `auto` permission policy, a tool call can run without approval, wait for it, or be denied, and Claude Managed Agents can send extra model requests to evaluate the call. Where it is available, `auto` is the default for the agent toolset and MCP toolsets, so an agent with no policy set can produce these requests.

AWS operates and bills the service on Amazon Bedrock. The Charges section of AWS's guide to Claude Managed Agents explains how AWS charges for the evaluation requests.